**Choosing the Sentry alert endpoint**

An alert that fires when an aggregate crosses a threshold is a metric alert, created at the organization level through `/api/0/organizations/{org}/alert-rules/` with the body below. An alert defined by rules within a single project is an issue alert, managed at `/api/0/projects/{org}/{project}/rules/` using `conditions[]`, `filters[]`, `actions[]`, `frequency` and `actionMatch`. The sentry-api skill in Anthropic's claude-tag-plugins repository describes these as Sentry's two alert rule types.

```
{"name","dataset","query","aggregate","timeWindow","thresholdType","triggers":[{"label","alertThreshold","actions":[...]}]}
```